**Getting every cached segment reused on the next Claude request**

Full reuse of a segmented cache requires leaving all earlier content as it was and only adding a turn at the end. In that case tools, instructions, RAG documents and prior conversation are all reused, four segments out of four. If the app instead changes the existing conversation, reuse drops to three segments, provided the tools, instructions and documents are the same as before. Such edits can trigger a 400 error on models with preserved thinking when thinking blocks are sent back. The counts apply to Claude's prompt caching in the Messages API with four `cache_control` breakpoints.